An astronomy club's volunteer is scripting captions for the gallery of telescope shots. She has fetched a photo in Python and now holds raw bytes, but the request to Claude needs the picture written out as text, and she is unsure how to get from one to the other.

For the `base64` source type of the Claude Messages API, Anthropic's Python vision example does this in a single expression:

```python
import base64
import httpx2

image_url = "https://platform.claude.com/docs/images/vision-example.jpg"
image_data = base64.standard_b64encode(httpx2.get(image_url).content).decode("utf-8")
```

Read it from the inside out. `httpx2.get(image_url).content` downloads the image's bytes. `base64.standard_b64encode(...)` encodes them. `.decode("utf-8")` turns the encoded result into a string. Note that the HTTP library imported here is `httpx2`.

She swaps in her gallery address and places `image_data` in the `data` field of the image block's `source`, beside `"type": "base64"` and, for a JPEG, `"media_type": "image/jpeg"`.